# Migration note: moving a PHP streaming handler to `->beta->messages`

Suppose a service streams Claude API responses through `$client->messages` in the Anthropic PHP SDK, and one endpoint now has to go through `->beta->messages`. The handler needs edits in two places, and its overall structure can stay.

## Edit 1: the accumulator factory

`Anthropic\Lib\Streaming\MessageAccumulator` turns stream events into the complete final message, with parsed tool input, the stop reason and usage. Because it does this, the handler has no need to concatenate deltas (the content fragments inside events) itself. The class has one factory method per kind of stream:

| Stream created through | Factory |
|---|---|
| `$client->messages` | `MessageAccumulator::forMessages()` |
| `->beta->messages` | `MessageAccumulator::forBetaMessages()` |

The migrated endpoint therefore starts with:

```php
$accumulator = MessageAccumulator::forBetaMessages();
foreach ($stream as $event) {
    $accumulator->accumulate($event);
}
```

## Edit 2: the event and delta imports

The old handler imports classes like `RawContentBlockDeltaEvent` and `TextDelta` from `Anthropic\Messages`. A beta stream uses different classes for its events and deltas: their names carry a `Beta` prefix and they live in `Anthropic\Beta\Messages`. Each `use` line and each `instanceof` test in the loop has to point at the beta counterpart.

This includes the branch that previews tool input. In the old handler, that branch matches an `InputJSONDelta` and displays `$event->delta->partialJSON`, a property whose `JSON` is all capitals. The class named in that test is among those that switch to the `Beta`-prefixed version.

Endpoints that continue to call `$client->messages` keep `forMessages()` and their `Anthropic\Messages` imports.